**I finished the guided demo in Anthropic's agent-sdk-workshop and went looking for the three on/off switches in a breakout. Where did they go?**

The breakouts don't use them. Three booleans are how the guided demo is configured: you flip them and the company-briefing agent changes. In the breakout exercises of agent-sdk-workshop you build the configuration from parts instead. You pick which tool categories the agent gets, you pick which sub-agents it gets, and you edit the system prompt directly. In the `00-warmup` breakout those three settings are named `TOOL_CATEGORIES`, `SUBAGENTS` and `SYSTEM_PROMPT`. To switch memory off there, for example, you remove `"memory"` from the `TOOL_CATEGORIES` list and run the agent again.